AWS Amplify is the deployment route described in the README of the Claude Customer Support Agent quickstart (anthropics/claude-quickstarts). The steps run in this order:

1. Open the AWS Console and select Amplify.
2. Click "Create new app".
3. Select GitHub, or a preferred provider.
4. Choose the repository.
5. Edit the YAML file.
6. Create a new service role or use an existing one.
7. Click "Advanced settings" and add the environment variables.
8. Click "Save and deploy" to start the deployment.